**A small example for learning how LLM agents work**

Developers who want to study how agents built on large language models (LLMs) operate against the Claude API, in code kept minimal for teaching, can find such an example in the GitHub repository anthropics/claude-quickstarts. It should not be mistaken for a software development kit: the README stresses that it is NOT an SDK and calls it a reference implementation of key concepts instead. Within Claude Quickstarts, this educational implementation is the project named `agents`.